**Q: New to this. How does my Python code tell that Claude refused, and where's the credit token everyone mentions?**

Both answers are in the response's `stop_details`. First confirm that `stop_details` exists, then test whether its `type` equals `"refusal"`. The token is `stop_details.fallback_credit_token`. It belongs to fallback credit, a Claude Platform beta (header `fallback-credit-2026-07-01`) that bills a retry on another model at cache read prices when the retry includes the token. A refusal may arrive without one, so check it before planning any retry that uses it. Here `response` is the result of `client.beta.messages.create` and `messages` is the original conversation:

```python
details = response.stop_details
attempts = []
if details and details.type == "refusal":
    token = details.fallback_credit_token
    if token:
        attempts.append((messages, token))
```